Tired of adjusting settings for each new branch, a developer on a chess-training site puts a star at the end of the pattern that decides which GitHub Actions runs get administrative access to Claude. Outside contributors open pull requests against that repository.

In Claude Platform's Workload Identity Federation, a federation rule's `subject_prefix` is an exact match unless it ends in `*`. The star makes this rule dangerous because it grants `org:admin`, the scope that covers the whole organization. A trailing wildcard also matches `pull_request` runs, including those triggered from forks, so anyone able to open a pull request can mint an `org:admin` token.

```text
Too broad:  repo:my-org/my-repo:*
Pinned:     repo:my-org/my-repo:ref:refs/heads/main
```

The fix is to pin the subject to a protected branch, as in the second line.